**Q: My first Claude Motion attempt was pretty generic. I just typed "make an animation about our sales." What should I be telling it?**

Give Claude three pieces of context: who will watch the animation, where it will play, and about how long it should run. Then attach the material you want used, such as the report, data, or images, so that the animation is built from your own content. A stronger request would be "Make a 30-second explainer of this sales report for the whole company, to play at our all-hands," sent with the report attached. Claude Motion is in beta on Team and Enterprise plans.